**Images appearing or disappearing between requests**

Going from a request with no images to one that has them, or the reverse, invalidates the messages cache in Claude API prompt caching. The messages cache is the last of three prefix levels, after `tools` and `system`. This rule matters to anyone building with the computer use tool, because screenshots are images and their presence affects that cache. If an application removes every screenshot from the history it sends back, image presence has been toggled and the cached messages are invalidated, while the earlier tools and system levels are not hit by that change.